`maxEffortLevel`, the Claude Code setting (v2.1.267 or later) that caps a session's effort level, or depth of reasoning, is applied on the client, so some requests can run above it. Apart from those, a request for a higher level runs at the cap on every provider, including Amazon Bedrock, Google Cloud's Agent Platform and Microsoft Foundry. The cap covers levels that come from `/effort`, the `/model` picker, `--effort`, `CLAUDE_CODE_EFFORT_LEVEL`, the `effort` frontmatter of a skill or subagent, and the model's own default.